To get a PDF showing in the interactive viewer of Claude's PDF Viewer plugin, a user has a dedicated slash command available. The Claude marketplace listing for the plugin, which covers viewing, annotating and signing PDFs, sums up the command's purpose as "Open a PDF in the interactive viewer". Of the four commands that the plugin includes, the one with this role is `/open`.